After turning on Resumable Messages, the developer of a grant-proposal drafting tool sees two changes when Claude declines midway through a draft. The passage that was being written is absent from the response, and the retry code no longer finds the token it used for avoiding a second cache write charge.

Both changes are expected on the Claude API. With Resumable Messages on, a refusal (`stop_reason` set to `refusal`) leaves the interrupted block out of `content`. The refusal can also return a token to resume on another model, and that token replaces the fallback credit token, the one that custom retry code otherwise redeems to avoid paying for a second cache write.

The tool's retry path should look for the resume token and use it to continue on another model. Since the token can be returned but isn't promised, the code should also handle its absence.